A DevOps engineer at a staffing company runs everything in containers on cloud servers with no screens attached. She has been asked to host a Zoom meeting bot and worries that it will need a desktop.

According to the Zoom plugin's `meeting-sdk/linux` skill, it will not. The skill describes the Zoom Meeting SDK for Linux as a C++ library optimized for headless server environments. Headless operation means no GUI is required, which suits Docker and cloud deployments like hers. The SDK also comes with pre-configured Dockerfiles for CentOS and Ubuntu, giving her a starting point on either distribution.

For the details of dependencies, Docker and CMake, the skill sends readers to `references/linux-reference.md`, and that same file has a troubleshooting part for build errors.